**`OTEL_LOG_TOOL_DETAILS` is unset on our machines, so no tool arguments can reach our Claude Code telemetry backend. Correct?**

Mostly, but there is an exception. Claude Code's OpenTelemetry export omits tool input arguments by default, yet the mobile simulator action event includes some arguments whether or not you set `OTEL_LOG_TOOL_DETAILS`. For example, `sdk_host.url` holds a URL's host and path, and `sdk_host.bundle_id` holds an app's bundle identifier. Those two are examples, so look over the event's other attributes as well. Because leaving the variable unset doesn't remove these values, configure your telemetry backend to filter or redact the attributes as needed.